Match previews on a sports-analytics site are assembled by several agents at once. The overall job reads "running", but the editor wants to see which individual helper is busy, paused or finished.

Session-level status is too coarse for that. Claude Managed Agents reports transitions for each thread through four events: `session.thread_status_running`, `session.thread_status_idle`, `session.thread_status_rescheduled` and `session.thread_status_terminated`. The idle one carries a `stop_reason`, so the editor's panel can say why a helper stopped rather than merely that it did.

These events are mostly seen in multiagent sessions, yet receiving one does not prove that subagents exist. The primary thread of a single-agent session also emits `session.thread_status_idle` when it pauses at the session budget. If the site reuses the same handler for its simpler one-agent jobs, that handler should accept the event there and not treat it as unexpected.